**Separating a client timeout from other connection failures in Ruby**

A timeout, meaning the SDK stopped waiting, counts as a connection failure in the Claude API Ruby SDK. To treat it separately, rescue `APITimeoutError` ahead of `APIConnectionError`, which also handles mid-stream drops. Error responses and stream error events go to `APIStatusError`, where `status` identifies a classless status like 402. Compare `type` and `error_code` with symbols, not strings. A final `APIError` clause covers all of these.

```ruby
begin
  # Claude API call
rescue Anthropic::Errors::APITimeoutError
  # SDK stopped waiting
rescue Anthropic::Errors::APIConnectionError
  # other connection failures
rescue Anthropic::Errors::APIError
  # the rest
end
```